Claude for Financial Services Skills are six specialized tools that give Claude targeted capabilities for financial analysis, research and document creation. They are in research preview, available only to Claude for Financial Services users who join the waitlist and are granted access. The first best practice for using them is to be specific about requirements. A prompt should clearly state the company name, the type of analysis, and any specific parameters the work needs. A comps request, for example, can name the target company, say that a comps analysis is wanted, and ask for five public peers with valuation multiples and operating metrics for each.